**Good and poor choices in Zoom Team Chat cards, compared**

The message card reference in the partner-built Zoom plugin (team-chat skill, `anthropics/knowledge-work-plugins` repository) frames its best practices for Zoom Team Chat chatbot cards as pairs of things to do and things to avoid. A card is the structured message that a chatbot posts, and the advice covers three of its parts: button labels, colors and fields.

| Area | Recommended | Advised against |
|---|---|---|
| Button labels | Clear and action-oriented: "Approve Request", "View Details", "Cancel Order" | Vague: "OK", "Click Here", "Button" |
| Colors | Semantic colors, meaning each color stands for a kind of message | Random colors without meaning |
| Fields | Concise keys with informative values | Keys that are too long |

On labels, each recommended example pairs a verb with the thing it acts on, while none of the discouraged ones names what the click will do.

For color, the reference assigns four hex values to four meanings. Green `#10b981` marks success. Red `#ef4444` marks errors and destructive actions. Blue `#3b82f6` is for info, and orange `#f59e0b` is for warnings.

Fields are key-value pairs shown in columns, and the contrast there is easiest to see in code. The recommended form is:

```javascript
{ "key": "Status", "value": "Active" }
```

The discouraged form carries the same value under a much longer key:

```javascript
{ "key": "The current status of the request", "value": "Active" }
```

That second key is far below the 256-character limit that the reference sets for a field key, so the objection to it is a matter of style and not of exceeding the maximum.